To send Claude through an MCP tunnel in Claude Enterprise while browsers keep a sign-in URL they can load, one OAuth document lists both kinds of address. The issuer and the endpoints that Claude calls go on the tunnel hostname, the browser's endpoint stays reachable for browsers, and `S256` is kept:

```json
{
  "issuer": "https://auth.abc123.tunnel.anthropic.com",
  "authorization_endpoint": "https://sso.example.corp/authorize",
  "token_endpoint": "https://auth.abc123.tunnel.anthropic.com/oauth/token",
  "registration_endpoint": "https://auth.abc123.tunnel.anthropic.com/oauth/register",
  "code_challenge_methods_supported": ["S256"]
}
```

The excerpt shows the authorization server's `/.well-known/oauth-authorization-server` after it has been edited with the split metadata method.